**Q: Which exception does the Anthropic Python SDK give me when Claude hits the token limit? My `except` block never fires for it.**

Hitting `max_tokens` isn't a failed request, so you find it by reading `response.stop_reason` once `client.messages.create(...)` has returned. The `except` clause is for real errors, meaning HTTP 4xx or 5xx responses from the Claude Messages API. Catch `anthropic.APIStatusError` there and branch on `e.status_code`:

```python
client = anthropic.Anthropic()

try:
    response = client.messages.create(
        model="claude-opus-5-6",
        max_tokens=1024,
        messages=[{"role": "user", "content": "Explain how tides work."}],
    )
    if response.stop_reason == "max_tokens":
        print("Response was truncated")
except anthropic.APIStatusError as e:
    match e.status_code:
        case 429:
            print("Rate limit exceeded")
        case 500:
            print("Server error")
```

The check inside `try` handles successful responses, and the `except` branch handles failed requests.